Webhook events of the `deployment.*` type cover the lifecycle of a scheduled deployment, which is an agent that Claude Managed Agents (beta header `managed-agents-2026-04-01`) runs on a cron schedule. Six kinds of change are delivered: created, updated, paused, unpaused, archived and deleted. An application that receives these events can respond to a change without polling the deployment. The outcomes of individual scheduled runs belong to a different family, `deployment_run.*`.